Where do the screenshots go when Claude drives a desktop? They are captured and stored in the developer's own environment, as are mouse actions, keyboard inputs, and session files; Anthropic doesn't store them. The images and action requests still pass through Anthropic for real-time processing during each API call, with retention of those requests set by the API and data retention policy. This client-side design is why the computer use tool is eligible for zero data retention (ZDR), subject to restrictions for Covered Models.